A procurement analyst asks for last month's discussion of a packaging supplier, and the email search comes back empty. Perhaps the thread is older than he remembers, or the supplier went by another name.

The search-strategy skill, part of the enterprise-search plugin in the GitHub repository anthropics/knowledge-work-plugins, separates two kinds of empty result. When one source (a single connected tool such as email) returns no results, the skill tells Claude to try broader query terms, remove date filters and try alternate keywords. Dropping the date filter would catch an older thread, and alternate keywords would catch a different name. When all sources return nothing, the instruction changes: Claude suggests query modifications to the user. In that second case the analyst would receive proposals for rewording his question.